Attribution, as the performance-report skill in Anthropic's marketing plugin defines it, determines which marketing touchpoints get credit for a conversion. The skill explains that this matters because buyers typically interact with multiple channels before they convert. It covers six common attribution models: last touch, first touch, linear, time decay, position-based (also called U-shaped) and data-driven.